**Do Claude's cross-session notes expire in Claude Code?**

The notes Claude writes for itself between sessions, called auto memory, survive the age-based sweep that clears old transcripts under `cleanupPeriodDays`. Their directory is deleted in just one case: it held nothing for the full retention period. Versions earlier than v2.1.228 behaved differently, since the sweep mistook subfolders there for session data and could remove old files within them. The directory in question is `~/.claude/projects/<project>/memory/`.